**Q: Before I spend an afternoon tinkering with wording, is there a known prompt for getting Claude to describe where a chunk sits in its document?**

Yes. The Claude Cookbook guide "Enhancing RAG with Contextual Retrieval" (September 13, 2024) uses this Python template:

```python
CHUNK_CONTEXT_PROMPT = """
Here is the chunk we want to situate within the whole document
<chunk>
{chunk_content}
</chunk>
Please give a short succinct context to situate this chunk within the overall document for the purposes of improving search retrieval of the chunk.
Answer only with the succinct context and nothing else.
"""
```

Fill it with `CHUNK_CONTEXT_PROMPT.format(chunk_content=chunk)`. The prompt refers to "the whole document", so it is sent as the second text block of a user message whose first block holds the full document in `<document>` tags. The guide embeds the reply together with the chunk.